Objectives and Endpoints is a protocol part of about 50 lines that the clinical-trial-protocol skill in Anthropic's anthropics/healthcare repository tells Claude to write as a table with three columns:

```
Objective | Endpoint | Justification
```

The table holds 1 primary row, 2-4 secondary rows and, if applicable, 1-3 exploratory rows. Its objectives and endpoints must match exactly those in the Synopsis table and in the Statistical Analysis section, which the skill generates later, in Step 4.